**Coordinate rescaling for Claude Opus 5.6**

Coordinate rescaling code, which adjusts point or bounding-box coordinates for images, must use the image limits of Claude Opus 5.6: 2,576 pixels on the long edge and 4,784 visual tokens. Code written for Claude Opus 4.6, 4.5 or 4.1 may still assume 1,568 pixels and 1,568 visual tokens. Those lower values can give wrong coordinates on the newer model.